**What audit details get logged for each decision in the Claude Code prior authorization skill?**

Each decision record written by the Prior Authorization Review Skill, in Anthropic's anthropics/healthcare repository, includes an `audit` object inside `waypoints/decision.json`. The Decision & Notification subskill fills it in according to this template:

```json
"audit": {
  "reviewed_by": "AI-Assisted Review",
  "review_date": "...",
  "turnaround_hours": float,
  "confidence": "HIGH/MEDIUM/LOW",
  "auto_approved": true/false
}
```

The `reviewed_by` field carries the label "AI-Assisted Review", and `review_date` gives the date of the review. Turnaround time is stored in hours as a float in `turnaround_hours`. Confidence appears as one of three levels, HIGH, MEDIUM or LOW, and `auto_approved` is a true/false flag.